Cleanup of stored agent history falls to the developer in Claude Managed Agents, which is in beta. If a team runs many trial tasks and deletes nothing, the transcript of each one is still stored afterward. Deletion is what ends that storage. The reason lies in the resource that holds the work: the session, which Managed Agents treats as a stateful resource.